**Q: Can the refresh token decision wait until after our first customers have connected through Linked billing?**

It can, at the cost of a second approval from each of them. If your back end will bill with customers' own access tokens, turn on **Offline access** before anyone links your Linked billing app (beta on Claude Platform). The setting, on the app's **Permissions** tab in the Claude Console, lets you ask for the `offline_access` scope, which gets you refresh tokens.

Enabling it later doesn't supply refresh tokens for existing connections. Every customer who is already linked must approve again, with your app asking for `billing:attribution offline_access`. Approving again means going through the same approval as the first time, with the customer's existing user profile. Don't unlink them beforehand.